Evidence Skills by Devkind, a Claude marketplace plugin made by Devkind, covers six areas of Evidence.dev through its unofficial Agent Skills. These are charts, inputs, maps, data sources, the CLI (command-line interface) and custom components. The skills in all six areas are intended for AI coding agents working with Evidence.dev.